**Our catalog has hundreds of tools, but the agent leans on four of them. How should I split what loads up front?**

Keep those four loaded and defer the rest. On the Claude API, marking a tool `defer_loading` puts it behind tool search, and its definition loads only when it is needed. The guidance is to leave your 3 to 5 most used tools loaded, so Claude can call them without searching first.

The saving has been measured. In Anthropic's test on an earlier model, an agent with its extra tools deferred behind tool search cost the same at every catalog size: $0.56 per run at up to 502 tools. Loading all definitions pushed the run cost from $0.55 to $1.02 at 502 tools.